An operations engineer runs everything on Linux servers with no screen attached. His manager wants a bot that works with Zoom meetings, and a colleague separately wants to capture raw data from a custom video product. He asks whether Zoom has examples that run without a display.

Zoom has one for each SDK. `meetingsdk-headless-linux-sample` is a headless Linux bot for the Meeting SDK, and it uses Docker. `videosdk-linux-raw-recording-sample` is the Video SDK sample for Linux headless raw data capture. Headless here means running with no graphical interface.

The manager's bot starts from the Meeting SDK repository, and the colleague's capture work starts from the Video SDK one. Both sit under `github.com/zoom` and are named in `community-repos.md`, the sample list in the Zoom plugin within Anthropic's `knowledge-work-plugins` GitHub repository.